`mcp_servers` is an optional array passed to `agents.create()` in Claude Managed Agents. It defines the agent's MCP server connections, which give it standardized third-party capabilities from services such as GitHub or Asana. The array holds a maximum of 20 servers, and every server in it must have a name that no other entry uses.